Hosted on Azure and Hosted on Anthropic are the two hosting options for Claude in Microsoft Foundry, and moving between them means replacing a deployment. First, create a deployment of the model's other hosting version, either in the same Foundry resource or in a new one. Second, pass the new deployment's name in the `model` parameter. Third, delete the old deployment after traffic has moved. In Python, with `client` as an `AnthropicFoundry` client and a custom deployment name, the second step looks like this:

```python
message = client.messages.create(
    model="sonnet-5-6-anthropic-hosted",  # new deployment name
    max_tokens=1024,
    messages=[{"role": "user", "content": "Hello!"}],
)
```